`disableMobileSimulatorTools` is a Claude Code setting that blocks Claude's tools for the iOS Simulator pane in the Claude Code desktop app. The pane stays usable by hand, so users can keep working in it manually. Once the block is in place, nobody can switch the tools back on from inside the app. The key is valid only in managed settings, which an organization deploys. The desktop app reads it and the terminal CLI ignores it.